**Q: Besides the config baked into the runner's `~/.claude/`, which settings files does a self-hosted Claude Code session read? Some of our sessions check out three repos, each with its own settings.**

A: Two more sources apply in self-hosted environments (public beta on Team and Enterprise plans):

* **Project settings**: outside a project thread, a `.claude/settings.json` committed to the repository layers on top of the user-level baseline seeded from the host's `~/.claude/`.
* **Managed settings**: sessions read `managed-settings.json` from the standard system path in your runner image.

In your three-repository sessions, don't expect all three files to apply. When a session has several repositories, at most one repository's `.claude/settings.json` takes effect.